A parking app's developer reads the newest event for each security control and shows its value as the sign-off in force. One control displays Completed, yet that event describes the sign-off ending.

The events are `org_security_control_attestation_updated` activities from the Activity Feed of Claude Platform's Compliance API, covering attestations on the Security posture page. When `action` is `lapsed`, the attestation ended automatically, and `status` holds the value that ended: `completed`, `accepted_risk`, or `control_failed`. It equals `previous_status`. The code must check `action` before it displays `status` as active.

Three limits apply as well. A `lapsed` activity can arrive later than the change that caused it. Attestations of manual controls never get one. Not every change that could end an attestation gets one either, so a control without a `lapsed` activity is not thereby shown to be still attested.